**Q: I'm a backend developer who has never used Claude programmatically. Is there one course that goes from the basics through to agents? What would it cover?**

Claude Academy's "Building with the Claude API" follows that path. Its modules run in this order:

1. Accessing Claude with the API
2. Prompt evaluation
3. Prompt engineering techniques
4. Tool use with Claude
5. RAG and Agentic Search, where RAG stands for retrieval augmented generation
6. Features of Claude
7. Model Context Protocol (MCP)
8. Anthropic apps, covering Claude Code and computer use
9. Agents and workflows

You would start with getting an API key and making a request, and reach agent and workflow design in the last teaching module. A final assessment follows it.